**Q: I use uv for all my Python projects. I assume I can use it with the computer-use-best-practices quickstart and skip activating the venv? Also, does the browser part need anything extra?**

Your assumption holds. The README of the computer-use-best-practices quickstart in anthropics/claude-quickstarts offers uv as a faster setup:

```bash
uv sync
uv run playwright install chromium
```

With uv installed, any of the README's `python ...` commands can be prefixed with `uv run` instead of activating the venv. As for the browser, the `browser` tool needs a headless Chromium, which is a one-time download of about 150 MB. The second command above fetches it. Without uv, the equivalent is `python -m playwright install chromium`.